To stress-test an application, developers simulate traffic, record a baseline, make improvements and measure how throughput and latency change under production-like load. Getting accurate results takes a sophisticated environment and realistically generated data, and repeating the loop of implementing, deploying and measuring stretches the work over several sprint cycles. This is how Anthropic characterizes load testing and benchmarking in "Optimize code performance quickly," an October 2025 article on claude.com.